**Choosing a Java SDK version for the 5.5 models**

A Java project that pins its SDK version can check that pin against the dates when model support was added. On 2026-09-22, version 2.65.0 of the Anthropic Java SDK brought inline tool definitions, MCP tool-list pinning (beta) and `claude-opus-5-5`. On 2026-09-28, version 2.66.0 brought `claude-sonnet-5-5`. The last of the three came on 2026-10-07, when version 2.69.0 added `claude-haiku-5-5`.